Lucia, a sector analyst, is picking up a company her team has never modelled. She has the stock symbol and a list of assumptions, and no workbook yet. Her deskmate Omar has a different job: refreshing the model he has long maintained for a company he already covers.

The `model-builder` component of the Model Builder plugin, in the Claude marketplace, suits Lucia. From a ticker and an assumption set, it builds four kinds of model live in Excel: DCF (discounted cash flow), LBO (leveraged buyout), three-statement and trading comps (comparable company analyses). It is meant for cases that need a clean model from scratch, so Lucia supplies her ticker and assumptions and asks for the type she wants. Omar's task falls outside its purpose, because `model-builder` is not for updating an existing coverage model.